# Worked example: tracing one mod through an organization's Claude Code controls

An organization deploys managed settings containing a `PreToolUse` hook and a `WebFetch` deny rule. A developer also has a `PreToolUse` hook in a project settings file, and has installed a mod, which is a plugin that runs code inside Claude Code. The mod registers a `tool.call` hook.

**Case 1: the managed hook blocks Claude's call.** Managed `PreToolUse` hooks run before any mod's `tool.call` hook. The call is blocked, and the mod's hook doesn't run for it.

**Case 2: the mod rewrites an accepted call.** The managed hook lets the original through, and the mod changes it. Claude Code runs the managed hook again on the rewritten call, which by default it can still block. If the call survives, the project's hook runs, because `PreToolUse` hooks from non-managed settings files and plugins come after the last mod.

**Case 3: the mod answers the call itself.** The tool is never run, and the project's hook is never run either.

**Case 4: the mod calls `$.http.fetch`.** The `WebFetch` deny rule doesn't stop the request, even though it is in managed settings. Setting `CLAUDE_CODE_DISABLE_WEB_FETCH` would not stop it either, as that turns off only the WebFetch tool. Had the organization's policy disallowed WebFetch, Claude Code would have refused this request and the same request from any other mod.

**Case 5: the mod starts a program with `$.process.run`.** The program connects to the network using the developer's own access. The WebFetch policy, deny rules, `CLAUDE_CODE_DISABLE_WEB_FETCH`, `CLAUDE_CODE_DISABLE_NONESSENTIAL_TRAFFIC` and a policy hook on `http.fetch` don't cover it.